**Schema notes: a local table that mirrors Claude Tag records**

Suppose an internal dashboard keeps copies of Slack channel and workspace records from the Claude Tag API (beta, header `experimental-claude-tag-2026-10-21`, Claude Enterprise organizations only). One table can hold both kinds, since the two objects share their fields: IDs, settings with their sources, and setup and last-change times.

| Column | Filled from | Remark |
| --- | --- | --- |
| Kind | `type` | Either `slack_channel` or `slack_workspace`. |
| Slack workspace | `workspace_id` in `slack` | Present on both kinds. |
| Slack channel | `channel_id` in `slack` | Empty for workspaces. |
| Claude Tag ID | The object's own ID | `slch_` for channels, `slws_` for workspaces. |
| Last seen change | `updated_at` | A cue to read the channel again. |

The schemas are `beta_claude_tag_slack_channel` and `beta_claude_tag_slack_workspace`.

If the table also tracks Slack channels that Claude Tag doesn't know yet, the Claude Tag ID column has to allow empty values. That ID is distinct from Slack's and exists only once Claude Tag holds a settings record, the state called "set up".

Don't name the timestamp column "setting changed at". A channel's `updated_at` advances when a setting changes through the API, in claude.ai, or in Slack, yet it can also advance for a change that no response reveals. Read the channel again and compare values before recording a change. The reverse gap exists too: when a person changes the reply mode of a channel shared across workspaces of a Slack Enterprise Grid, the timestamp might stay put.

Claude Tag Bundle attachments need their own table and refresh. Attaching a Bundle to a channel or detaching it doesn't move `updated_at` by itself, so fill that table by checking where each Bundle is attached.